**Self-hosted sandbox: do web searches and page fetches go out through my machines?**

They don't. The web search and web fetch tools in Claude Managed Agents (beta) execute on Anthropic's side rather than inside the sandbox, the isolated workspace where the agent runs commands. This is true for an Anthropic-managed cloud environment and remains true when you host the sandbox yourself.

Your worker, the program you run for a self-hosted sandbox, handles bash and file tool calls and any custom tools it serves. Web search and web fetch are outside that set. To limit which sites those two tools use, restrict their domains.